**What can still change in the MCP spec between soft freeze and hard freeze?**

Bug fixes, polish, and clarifications, and only inside the frozen scope. SEP-3398, the Model Context Protocol release cycle proposal accepted on 2026-10-14, sets soft freeze at 2.5 months before release and hard freeze at 1 month before.

At soft freeze, the release managers publish the frozen scope along with the deferred proposals, so you can see what your fix may touch. Corrections go through normal review and applicable testing requirements, and they must be merged before hard freeze. New features and substantial redesign are out for that release and move to a later cycle. Once hard freeze starts, changes require emergency approval.